**Q: Can a single Claude request get more retry attempts than the rest?**

Using the Anthropic Rust SDK (beta). Most calls can keep the normal behavior, but one matters enough that I'd like it to try harder. Do I need a second client?

**A:** One client is enough, because `max_retries()` works at two levels. Chain it onto an individual call, before `.await`, to set the count for that request alone:

```rust
let message = client.messages().create(params).max_retries(5).await?;
```

Call it on the client builder instead to change the default for every request. Passing `0` there disables retries:

```rust
let client = ClientBuilder::from_env().max_retries(0).build()?;
```

If you set neither, the SDK retries eligible errors, such as timeouts, 429 and 5xx responses, up to two times, for three attempts in all.